**Q: Our Claude API tool library keeps growing. What design habits keep it obvious which tool fits a task?**

Two habits reduce selection ambiguity. The first is consolidation: related operations such as `create_pr`, `review_pr` and `merge_pr` become one tool with an `action` parameter, because fewer, more capable tools are easier for Claude to navigate. The merged tool's `input_schema` might include:

```json
"action": {
  "type": "string",
  "enum": ["create", "review", "merge"],
  "description": "The pull request operation to perform"
}
```

The second is namespacing. When tools span several services or resources, prefix each name with its service, as in `github_list_prs` or `slack_send_message`. Those prefixes keep selection unambiguous as the library expands, and they are especially important if you use tool search.